**Decision guide: running a batch of Claude tool calls**

When Claude returns several `tool_use` blocks in one Messages API response, your application decides the order in which they run. The right choice depends on the tools involved.

**Are they computer use or browser use calls?** Then there is no choice to make. Both the computer use tool and the browser use tool require you to run the batch in sequence and halt at the first failure. Each tool defines the exact text to return for skipped calls.

**Do your own tools have ordering dependencies?** Sequential execution that stops on the first failure is a valid strategy. Every skipped call still needs a `tool_result` marked `is_error: true`:

```json
{
  "type": "tool_result",
  "tool_use_id": "toolu_02",
  "is_error": true,
  "content": "Not executed: the preceding write_file call failed."
}
```

**Do you prefer running everything concurrently?** A call may then fail because the call it relied on had not finished. Return that failure with `is_error: true` and the error message that naturally resulted. Claude will issue the call again on the following turn.

**Are dependent calls showing up together too often?** Address it in the system prompt with this line: "Only batch tool calls that are independent of each other." The instruction reduces how often dependent calls share a batch, so keep your error handling in place for those that still do.

Independent, read-only operations are usually safe to run in parallel, and doing so lowers latency.